**Q: My service hands the Claude SDK a credential directly in code, but the machine also has `ANTHROPIC_API_KEY` exported for another tool. Which one wins?**

The credential in your code wins. A credential that your code passes to the Claude SDK comes before the `ANTHROPIC_API_KEY` environment variable, so the exported key isn't the one your service sends.

The variable, in turn, outranks a CLI sign-in and Workload Identity Federation: when it's set, the SDK and the `ant` CLI don't look for either. Those aren't the only entries, though. A second variable, `ANTHROPIC_AUTH_TOKEN`, also has a place in the full credential precedence order, so consult that complete order on the Workload Identity Federation reference page if the machine sets it too.